**Why a lab's data files come in as `application/octet-stream`**

Hye-jin supports a research group whose connector stores instrument output in an unusual format, plus JSON settings files. Her MCP server rejects uploads from Claude on the first call because the type isn't the one she expected.

When Claude uploads through the experimental MCP extension `io.modelcontextprotocol/files`, it takes `mimeType` from the file's name or its first bytes. For types that it doesn't know, it sends `application/octet-stream`.

An upload has two tool calls: the first carries the file's details without bytes, and the second comes after the bytes have reached storage. Her server should accept `application/octet-stream` on the first call. Because it takes text files such as JSON, it should accept `text/plain` there too. The real check belongs on the second call, where she can inspect the bytes. Claude transfers files only for connectors added from the Connectors Directory whose server serves MCP revision 2026-07-28.